**Will pulling old data again apply the new session definition?**

It will not. A chat's activity from before the change reached it was left as originally counted. Nor could a caller check which definition a particular chat was on, since the API did not expose that. Both points applied to the gradual rollout of the session rule for Chat and Cowork unified chats that the Claude Enterprise Analytics API announced on November 20, 2026.